**Q: I'm new to the Claude Messages API. Where do I put instructions that Claude should follow for the whole conversation?**

Put them in the request's top-level `system` field, which sits beside `model` and `messages`. That field is the place for a system instruction meant to apply from the first turn. The SDKs spell it slightly differently: Ruby calls it `system_`, while C# and Go capitalize it as `System`. In Python it is plain `system`:

```python
message = anthropic.Anthropic().messages.create(
    model="claude-opus-5-6",
    max_tokens=1024,
    system="Reply in plain text with no Markdown.",
    messages=[{"role": "user", "content": "Hello, Claude"}],
)
```

The deciding question is when the instruction should start to apply. An instruction that should only take effect partway through the conversation goes into `messages` instead, as a `"role": "system"` message on models that support it.